A goal proved and later raised in a math-proof siege run can end up as the theorem of `proof.md`, never presented as lesser. Two conditions apply. The newest [GOAL] line in the ledger is either not PROVED, or PROVED without two [AUDIT] certifications and with a proof that fails the verify report and repairs. And a PROVED [GOAL] line for a different claim is in force; with several, the latest wins. The raised goal is then reported afterward as attempted rather than as a gap, with Status naming the main claim and stating the raised goal was not reached. `/math-proof:siege`'s FINALIZE BRIEF sets this rule.